**Using a repository that needs Git LFS in Claude Desktop**

To work in the Claude Desktop **Code** tab with a repository that requires Git LFS, get Git LFS from git-lfs.com and install it, then run the setup command below and restart the desktop app afterward.

```bash
git lfs install
```

You will know these steps are needed when the app shows "Git LFS is required by this repository but is not installed."